Every Sunday at 3 a.m., a scheduled job on Aisha's build server asks Claude Code to refresh dependency versions and run the test suite. Nobody is awake then to approve anything, and she wants the job to settle approval questions on its own.

The flag for this is `--permission-prompts none`, passed to `claude -p`, the non-interactive form of Claude Code. It tells Claude Code that no one is available to answer permission prompts. Aisha pairs it with auto mode, in which a classifier reviews most actions instead of a person:

```bash
claude -p "Update the dependency pins and run the tests" --permission-mode auto --permission-prompts none
```

Her permission rules and the permission mode apply first. A call that still needs approval after that is denied unless a `PermissionRequest` hook allows it. The flag covers one run, so it stays in the scheduled command.